For Claude Fable 5.2, the output cap (the most tokens one agent turn may generate) decided much of the result in Anthropic's internal repository-task benchmark. Running at `high` effort, its default on the Messages API, Fable 5.2 solved 19.5% and 21.1% of tasks in two runs capped at 16,384 tokens, or about 20%. Single runs at 64,000 and 128,000 tokens solved 77.4% and 78.2%. At list prices, an attempt cost $6 USD under the 16,384 cap and $19 USD under the 64,000 cap. A turn that reached the cap ended its attempt.